Load spikes from growing usage were absorbed by cross-region inference in Amazon Bedrock, sparing the cyber defense company Vega from building that capacity on its own. Bedrock is the route by which Claude inference reaches Vega's customers, with VPC endpoints keeping traffic off the public internet, zero data retention, no training on customer data and pass-through pricing. Internal tooling and Claude Code at Vega use a second route in parallel, the direct Claude API.